A deal lawyer hears that a financing may be coming and asks which of the company's entities have recently been confirmed as in good standing. The report from the entity-compliance skill in the corporate-legal plugin (anthropics/claude-for-legal), run as `/corporate-legal:entity-compliance --report`, ends with a section on exactly that:

```
GOOD STANDING:
  Last confirmed: [date]
  Entities with confirmed good standing: [N] of [total]
  Entities not confirmed in last 12 months: [list]
```

It shows three things: the last confirmation date, how many entities out of the total have confirmed good standing, and a list of entities not confirmed in the last 12 months. The tracker file records such dates in the `confirmed_good_standing` field. The list matters to her because the skill's audit mode treats confirmations older than 12 months as stale and worth refreshing, especially when M&A or financing is anticipated.